**Forum reply: "My company gave me a Bedrock token and no IAM role. Now what?"**

You asked how to reach Claude on Amazon Bedrock's `bedrock-runtime` endpoint from a Rails app with only a bearer token, and how to handle caching, token counts and per-user profiles.

A bearer token can replace AWS credentials on Bedrock. Anthropic's Ruby SDK takes it as the API key, paired with a region:

```ruby
require "anthropic"

client = Anthropic::BedrockClient.new(
  api_key: "your-bearer-token",
  aws_region: "us-west-2"
)

message = client.messages.create(
  model: "us.anthropic.claude-opus-4-6-v1",
  max_tokens: 1024,
  messages: [{role: "user", content: "Hello!"}]
)
puts message.content.first.text
```

Since you mentioned a PHP admin panel too, the PHP SDK equivalent is:

```php
use Anthropic\Bedrock;

$client = Bedrock\Client::withApiKey('your-bearer-token', 'us-west-2');
```

Watch the SDK version with Claude Opus 4.6. The newest SDK defaults to API version `2026-10-21`, and models numbered 4.6 or lower can answer that with a 400 on Bedrock, so pin the last major version released before it.

**Caching your long system prompt.** Yes, prompt caching is available here. What is missing is the automatic kind, which uses a top-level `cache_control` field. Mark explicit cache breakpoints instead.

**Counting tokens before sending.** This goes through AWS. Call Amazon Bedrock's `CountTokens` API with an AWS SDK, and confirm that your model is one of the select models that support it.

**User profiles.** They work on `bedrock-runtime` with two conditions. The model has to accept a user profile ID, and the ID is sent inside the request body. Putting it in a header is the wrong place on this endpoint.